**`kms:GenerateDataKey` and `kms:Decrypt` on a customer's EFS key, plus limited S3 access**

`kms:GenerateDataKey` and `kms:Decrypt` are the key permissions that an end customer gives a platform's AWS role when the customer holds the S3 bucket and KMS key for Enterprise Frontier Safeguards (EFS) on Amazon Bedrock. The grant also includes `s3:GetObject` and `s3:PutObject`, restricted to `amazon-bedrock-retention-storage-validation/*`. The purpose of this access is to let the platform, the company serving Claude to that customer, save the bucket on the customer's Bedrock project.